**Q: Is there a way for our charity to handle donations from inside Claude?**

Yes, if your organization uses Chariot. Chariot is a plugin listed in the Claude marketplace at claude.com/marketplace/plugins/chariot, and its tagline is "Manage your nonprofit's DAF donations and deposits." The plugin lets a nonprofit manage its gift processing directly from Claude. You add it from that listing page with the "Add to Claude" button and connect your Chariot account, and the donation and deposit work then happens in the conversation with Claude.